**`@file://` and `@data://` in the `ant` CLI**

`@file://` and `@data://` are prefixes that force the encoding of a file reference in `ant`, the Claude API's command-line tool. A file reference is an `@`-prefixed path whose contents the CLI inserts into a request field. `@file://` forces plain text, and `@data://` forces base64. Without either prefix, the CLI detects the file type on its own and encodes binary files as base64 automatically.